An Enterprise custom role needs six permissions before its members can use Claude Code Projects, the public beta feature where Claude runs work as parallel threads. To find out whether a role falls short, open claude.ai/admin-settings/projects and look at the **Project coordinator** toggle. A missing permission shows up there as the caption **On for some roles**, and the control that adds what the role lacks is **Edit role access**, beside that toggle.